`knowledge-wiki/` is a Claude Managed Agents quickstart that distills a document corpus once into a knowledge wiki, which is a versioned memory store. A single dynamic workflow run of extractors, a resolver, analyzers and an organizer builds the wiki. Repeated analyst questions are then answered from the wiki instead of by re-reading documents, at a lower per-question cost, and every fact carries `[source | as-of]` provenance. The worked example is a real M&A data room, the 2024 Squarespace / Permira take-private, fetched from public SEC EDGAR filings.